What survives a port of advisor code from the Messages API to Claude Managed Agents (beta)? Your knowledge of which models can pair still applies, as does the distinction between advisors that return plaintext and those that return redacted results. The parsing logic doesn't, because guidance shows up as thread events where the server tool used `advisor_tool_result` blocks. Configuration must shrink too, as `max_uses`, `max_tokens` and `caching` have no counterpart in the `advisor` setting of the `multiagent` block, which can't be used on Amazon Bedrock.